**`anthropic-beta` and `anthropic-version` in Get Session examples**

The beta header `anthropic-beta: managed-agents-2026-04-01` and the version header `anthropic-version: 2026-10-21` appear in the Get Session curl examples for all three of these platforms: the Claude API, Claude Platform on AWS and Google Cloud (Anthropic managed). Get Session is the beta endpoint that retrieves a Managed Agents session by ID.

```bash
-H 'anthropic-version: 2026-10-21' \
-H 'anthropic-beta: managed-agents-2026-04-01'
```